The ChEMBL connector in Claude supports target-based drug discovery, which means identifying validated compounds for a therapeutic target of interest. A user can prompt Claude with "Find all approved kinase inhibitors that target EGFR with IC50 less than 100 nM". Another sample prompt is "What compounds have been tested against the BCL2 protein? Show me the most potent ones with their bioactivity data". Both draw on EMBL-EBI's ChEMBL database.